The `cold-start-interview` skill belongs to the legal-builder-hub plugin in Anthropic's GitHub repository anthropics/claude-for-legal. Once the interview is finished, the skill instructs Claude to write up the user's practice profile and to keep it short. The written file holds three things: the profile itself, the list of skills that were installed, and the user's registry preferences. Its layout follows the template found at `${CLAUDE_PLUGIN_ROOT}/CLAUDE.md`.